**Worked example: fixing a timeout bug in the Anthropic SDK for Rust**

Suppose a developer wants to submit a fix that closes a socket on timeout in the Anthropic SDK for Rust (anthropics/anthropic-sdk-rust on GitHub). The project's contributing guide lays out the path.

She begins by forking the repository and creating a branch from `main`. On that branch she writes the fix according to the code style guidelines, and she adds or updates tests as appropriate. Next she asks whether the change affects public APIs or user-facing behavior, because if it does, the documentation has to be updated too.

The change also needs a changelog entry, which takes the form of a new file in the `.changelog/` directory. The guide's own example fits her case. The file is `.changelog/close-socket.md`, and it holds a line such as:

```
fix(client): close the socket on timeout
```

Before submitting, she runs the formatting and linting scripts. The project uses rustfmt for formatting and Clippy for linting:

```sh
./scripts/format
./scripts/lint
```

She then runs the test suite, which needs Node.js on her machine, and confirms that all tests pass:

```sh
./scripts/test
```

With the suite passing, she opens a pull request that clearly describes both the change and its motivation. Merging has to wait for review, since all pull requests to the repository need at least one maintainer to review them first.